**Worked example: an organization inventory tool with the Anthropic Rust SDK**

An administrator wants a Rust tool that lists the organization's plugins, telemetry destinations and academy enrollments, shows the permissions of one RBAC (role-based access control) role, and fetches the content of one plugin version. Each params variable below holds the type named in the comment above it.

```rust
// PluginListParams
let plugins = client.organization().plugins().list(plugin_params).await;
// TelemetryDestinationListParams
let destinations = client.organization().telemetry_destinations().list(destination_params).await;
// EnrollmentListParams
let enrollments = client.organization().academy().enrollments().list(enrollment_params).await;
// PermissionListParams
let permissions = client.organization().rbac_roles().permissions().list(permission_params).await;
// VersionDownloadParams
let content = client.organization().plugins().versions().download(download_params).await;
```

The first call sends `GET /v1/organizations/plugins` and returns `Page<Plugin>`. The second sends `GET /v1/organizations/telemetry_destinations` and returns `Page<TelemetryDestination>`. The third returns `Page<AcademyEnrollment>` from `GET /v1/organizations/academy/enrollments`, and `list` is the single method that `enrollments()` provides.

Permissions belong to a specific role, so the fourth request carries the role's ID in its path: `GET /v1/organizations/rbac_roles/{rbac_role_id}/permissions`. It returns `Page<RbacRolePermission>`.

The last call is the only one of the five that does not return a `Page`. `download` sends `GET /v1/organizations/plugins/{plugin_id}/versions/{version}/content` and returns a `ByteStream`.

Suppose the administrator then finds a plugin and a destination that are no longer wanted. `client.organization().plugins().delete(PluginDeleteParams)` sends `DELETE /v1/organizations/plugins/{plugin_id}` and returns `DeletedPlugin`. For the destination, `client.organization().telemetry_destinations().delete(TelemetryDestinationDeleteParams)` sends `DELETE /v1/organizations/telemetry_destinations/{destination_id}` and returns `DeletedTelemetryDestination`.